Tasks and chats from the Claude tab can be missing from an organization's Claude Code metrics in Claude Console. One cause applies to Claude Desktop on 3P, version 20.24353.0 or later, using Anthropic's Claude API as inference provider. After the app has received the Claude Code server-managed settings from Anthropic, newly started tasks and chats respect some `env` variables that cut down the telemetry Claude Code sends to Anthropic. An example that produces this gap in the metrics is `DISABLE_TELEMETRY` with the value `1`.